The Zoom Marketplace at marketplace.zoom.us is where the app for Zoom MCP is created, according to the OAuth setup guide in the partner-built Zoom plugin (Anthropic's knowledge-work-plugins repository). The guide lists five steps:

1. Go to marketplace.zoom.us → Develop → Build App.
2. Create a General app.
3. Configure it for user-level OAuth, the per-user MCP path.
4. Set a redirect URL for the client or local test environment.
5. Note the client ID and client secret.